`result.result.type` is the value to switch on when handling results from Claude's Message Batches API. `"succeeded"` comes with the reply in `result.result.message`, whose `content` blocks of type `"text"` hold `block.text`. `"errored"` comes with an error, `"canceled"` marks a canceled request, and `"expired"` calls for resubmission. In this TypeScript SDK code, `result` is one item from `client.messages.batches.results()`.

```typescript
switch (result.result.type) {
  case "succeeded":
    for (const block of result.result.message.content) {
      if (block.type === "text") console.log(block.text);
    }
    break;
  case "errored":
    console.log(result.result.error.error.type);
    break;
  case "canceled":
    console.log("Canceled");
    break;
  case "expired":
    console.log("Expired - resubmit");
    break;
}
```